A text file sitting on disk reaches the Claude Files API from PHP once it has been opened for reading and its handle has been wrapped. The wrapper matters: an unwrapped handle in the `file:` argument ends in a `TypeError` instead of an upload. In the Anthropic PHP SDK (version 0.43.0 onward, where the Files API is out of beta), the method that does the wrapping is `FileParam::fromResource()`.

```php
use Anthropic\Core\FileParam;

// TypeError: file: fopen('upload_me.txt', 'r')
$file = $client->files->upload(
    file: FileParam::fromResource(fopen('upload_me.txt', 'r'), contentType: 'text/plain'),
);
```